**Fixing repeated "must send a smaller answer" errors from an MCP hook**

*Every few edits my Claude Code MCP tool hook complains: "If this keeps happening, the tool must send a smaller answer." What do I actually change?*

The message means the MCP tool's result was too large for Claude Code to read, so the `mcp_tool` hook gave no verdict. You can shrink the answer from either side. If you maintain the server, make the tool return less data. Otherwise, edit the hook itself: point its `tool` field at a different tool, or change the arguments in `input` so the answer comes back smaller. It's most pressing on `PreToolUse`, where this error makes Claude Code refuse the tool call being checked; on events like `PostToolUse` and `Stop` it is non-blocking.